Priya has inherited a tutoring platform with Zoom meetings built into it. Complaints arrive from every side: one tutor cannot join, another sees a black picture, and a third hears an echo. She wants a single place that sorts these symptoms by likely cause.

The Zoom plugin for Claude includes such a guide. The plugin is partner-built and lives in Anthropic's `knowledge-work-plugins` repository on GitHub. Its `meeting-sdk` skill holds a troubleshooting reference for the Zoom Meeting SDK at `partner-built/zoom-plugin/skills/meeting-sdk/references/troubleshooting.md`.

The guide addresses the Meeting SDK across all platforms and groups common problems into failed joins, authentication, video, audio and issues specific to the web. For each group, a table pairs a symptom with a possible cause and a solution. Priya can look up each tutor's complaint in the matching group and try the listed fix first.